A customer-managed key is your own encryption key attached to a workspace, and it is the only optional piece when planning Enterprise Frontier Safeguards (in beta) on Claude Platform on AWS. Attaching one is permanent. Doing so turns off some features, and it can permanently turn on Access Transparency, which records Anthropic personnel access to the data it covers.